**Carrefour plugin: Club advantages and loyalty credit**

The Carrefour plugin's listing in the Claude marketplace says that users who shop for groceries through it benefit from their Club advantages. It adds that they build up loyalty credit on every shop, using the French verb "cagnottez" for this. Both points sit under the heading "Budget maîtrisé" ("Budget under control"), so the listing presents them as a way to manage spending.